`token-weather` is a Claude Code mod published in the `claude-code/mods/` folder of the anthropics/claude-code-playground repository. It draws a live forecast of the context window and places it above the prompt. Like the other mods in that folder, it is a complete plugin with a hooks module, and it is a personal setup shared as-is, not a recommendation.